New quarterly earnings, fresh management guidance, a macro change or a revised assumption can each call for changes to a financial model. The Earnings Reviewer plugin on the Claude marketplace includes a skill for bringing that new data into the model: estimates are adjusted, the valuation is recalculated, and material changes are flagged. In the plugin's list of skills it appears as model-update.